**Q: I'm looking up our groups' Claude Code managed settings, and one came back as a 404 with `rbac_group_managed_settings_not_found`. What is it telling me?**

The error means that this RBAC Group has no Claude Code managed settings. Among the five error codes that the beta Claude Code Managed Settings API defines, it is the only one with HTTP status 404, and its `details` object has the type `BetaRBACGroupManagedSettingsNotFoundErrorDetails`. To give the group settings, create them with:

```
POST /v1/organizations/claude_code/managed_settings/rbac_groups/{rbac_group_id}
```

To find out which groups do have managed settings, call `GET /v1/organizations/claude_code/managed_settings/rbac_groups`, which lists them highest precedence first.